**Q: I'm new to calling Grafana over HTTP. What do I have to send with each request so that it accepts me?**

The Grafana plugin in Anthropic's claude-tag-plugins GitHub repository includes a skill named grafana-api, and its Grafana HTTP API endpoint reference gives one pattern for all calls. Every request goes to the base address held in `${GRAFANA_URL}` and carries a bearer token, held in `${GRAFANA_TOKEN}`, in the `Authorization` header. A request that has a body also declares that body as JSON through the `Content-Type` header:

```
Authorization: Bearer ${GRAFANA_TOKEN}
Content-Type: application/json     # on any request with a body
```

A request without a body needs only the first of those two headers.